**Q: Our CRM connection was down when I ran an estate brief. I assumed Claude would still offer to create follow-up tasks and tell me later if it couldn't. Is that how it works?**

No. The estate-and-tax-brief skill in Anthropic's Claude for Financial Advisors plugin tells Claude to offer only the go-deeper directions that the current run can actually deliver. CRM follow-up tasks, which the skill handles in its Step 8, count as a direction only where a CRM was actually reached. If yours wasn't, they are left off the menu entirely, so they are never offered and then withdrawn. Estate documents follow the same rule: if the estate platform never returned a document, Claude has no observation about it to explore further and is told not to offer one.